**Validate an MCP OAuth Credential (Claude API beta)**

Validate an MCP OAuth Credential is a Claude API beta endpoint that validates an MCP OAuth credential held in a vault. It is a `POST` request to the `mcp_oauth_validate` subpath of the credential. The path carries two identifiers: `{vault_id}` for the vault and `{credential_id}` for the credential inside it.

```
POST /v1/vaults/{vault_id}/credentials/{credential_id}/mcp_oauth_validate
```